**What to call a marketplace built on MCP Registry data**

Suppose a team wants to run a marketplace for Model Context Protocol (MCP) servers, with ratings from users and security scans. A service like this, which consumes the MCP Registry downstream and adds value to it, is called an aggregator. Such a project depends on a registry that is still in preview, which means its data could be reset and breaking changes could arrive before general availability.